**Which enrollments List Academy Enrollments includes**

List Academy Enrollments (`GET /v1/organizations/academy/enrollments`, a beta Claude API endpoint) returns an enrollment only when it belongs to a current member and counts toward the organization. An enrollment is one member's progress in one Claude Academy course. Usually it counts toward the organization that the member was signed in to at the moment of enrolling. The endpoint is limited to Claude Enterprise organizations; those with HIPAA readiness enabled and Claude Platform (Claude Console) organizations cannot call it.